To let colleagues find a Claude Team or Enterprise organization by their email domain at sign-up, someone logged in as Admin, Owner or Primary Owner makes two choices on one page, Organization settings > Organization and access. The first is which domain to expose, done with the toggle under Discoverable next to that domain. The second is how join requests are handled: New member approval, under User provisioning, offers "Approve automatically" and "Require admin approval." These steps turn on organization discovery, which isn't offered to organizations with single sign-on (SSO) enabled.